**What can Claude Tag actually see once Salesforce is hooked up? Can it change records too?**

With the Salesforce connector in place, Claude Tag can read four kinds of CRM records: accounts, contacts, opportunities, and cases. That access works in any channel where the Salesforce connector is on, so channels without the connector don't get it.

Updating records is possible, but it isn't automatic. Claude writes to Salesforce only if you grant write access. In practice you control this on the Salesforce side through the Permission Set assigned to the dedicated integration user that the connection runs as. Read-only is the recommended starting point, and with a read-only setup Claude can look up an opportunity but can't edit it.